`if "messages" not in st.session_state` guards the seeding of conversation history in the Python Streamlit app of Anthropic's Claude customer support example. When no history is stored, the app saves two messages: `TASK_SPECIFIC_INSTRUCTIONS`, imported from `config`, as the first `user` message, then an `assistant` message reading `"Understood"`. The session state next goes to `ChatBot`, the class that calls the API.

```python
import streamlit as st
from chatbot import ChatBot
from config import TASK_SPECIFIC_INSTRUCTIONS

if "messages" not in st.session_state:
    st.session_state.messages = [
        {"role": "user", "content": TASK_SPECIFIC_INSTRUCTIONS},
        {"role": "assistant", "content": "Understood"},
    ]

chatbot = ChatBot(st.session_state)
```